**Schema clinic: repairing an org-chart schema for Claude Opus 4.8**

A developer wants Claude Opus 4.8 to turn a staff list into JSON using structured outputs, the Claude API feature that constrains output to a JSON schema. The API accepted this draft:

```json
{
  "type": "object",
  "properties": {
    "name": { "type": "string" },
    "team": { "type": "string", "enum": ["Field sales", "Field Sales", "Support"] },
    "nickname": { "type": "string", "nullable": true },
    "manager": { "$ref": "#" }
  },
  "required": ["name", "team", "nickname", "manager"],
  "additionalProperties": false
}
```

Three lines need work under the rules for Claude 5.5 and earlier models.

**`manager`.** The reference `"$ref": "#"` points at the root schema. Outside `$defs` and `definitions`, the API accepts it, but Claude can't nest a value there. The field comes back empty or invalid, and no error is raised. A plain string holding the manager's name avoids the reference.

**`nickname`.** The keyword `nullable` comes from OpenAPI, not JSON Schema. Claude Opus 4.8 accepts most such keywords, but later models return an error, so a type array replaces it.

**`team`.** Two values differ only in capitalization, which these models don't guarantee for string `enum` or `const` values, in JSON outputs or in strict tool use. The drift usually lands on the first letter of a word after a space, and the response finishes normally with no error or special `stop_reason`. The values need distinct wording, and the consuming code should compare them case-insensitively.

The repaired properties:

```json
"team": { "type": "string", "enum": ["Field sales", "Inside sales", "Support"] },
"nickname": { "type": ["string", "null"] },
"manager": { "type": "string" }
```